A bike-rental app has a chat assistant, and riders keep asking which dock has bikes free right now. The developer's workaround is to tell Claude to print a marker such as "LOOKUP: Harbor Street" and then scan replies for that marker with a regular expression.

Custom tools on Claude Platform are built for this job. The developer defines a tool, in this case a dock availability lookup, and the work is split in a fixed way. Claude asks to call the tool. The developer's own code runs it and returns the result to Claude.

For the rental app, a rider asks about Harbor Street, Claude requests the lookup, the app's backend queries its database, and the count goes back. Claude does not execute a custom tool itself, so the lookup function remains part of the app's code.